**What is Claude Marketplace?**

Claude Marketplace is a single place from Anthropic that brings together three categories of offerings for Claude. The first category is connectors and plugins. The second is Claude-powered agents and products. The third is service partners, the category that builders enter by joining the Claude Partner Network. Anthropic announced in its Claude changelog that Claude Marketplace was available, under the headline "Claude Marketplace is now available," and described it as putting these three groups "in one place." The changelog entry tagged the release under the product Claude and the feature Plugins.